**Remote and branch argument, such as `origin/develop`**

`origin/develop`, or another remote and branch written the same way, names the base branch when you pass it to Claude Code's `/ship` or `/steward`. The argument applies on GitLab, Bitbucket, and Azure DevOps.

```text
/ship origin/develop
```

Type it from a branch other than the repository's default branch. Both commands need Claude Code v2.1.348 or later on these three hosts.